**What should I read off my agent before sending a model change, so that nothing gets wiped?**

Retrieve the agent and look at three settings that can sit beside the ID in `model`: `effort`, `speed` and `inference_geo`. Claude Managed Agents (beta) replaces the entire `model` value when you move to a new model, so any of the three that you leave out is reset. Resend the ones that you want. In this Python example, `agent` is the retrieved agent:

```python
updated_agent = client.beta.agents.update(
    agent.id,
    version=agent.version,
    model={
        "id": "claude-opus-5-6",
        "effort": "medium",
        "inference_geo": "us",
    },
)
```

This update omits `speed`, so the agent ends up at `"standard"`. If you send a setting that the new model doesn't support, the API answers with a 400 error and the agent stays exactly as it was.